**Q: What exactly counts against a Claude Managed Agents session budget? I assumed it was only tokens, and that the model policed it itself.**

Neither assumption holds. A session budget is a dollar cap on one session's list cost, and the platform meters three things toward that cost: tokens, web searches, and session running time. Enforcement comes from the platform, which makes the budget a hard stop on spend, and it works on any model that has a list price. If you start sessions through a deployment, the deployment applies the same budget to each session it starts. When you set the amount, write it in cents: "500" is $5. A session that reaches the cap, or goes a fraction past it, pauses with `stop_reason: budget_reached`.